Data-retention guarantees should not be assumed to follow a workload from Amazon Bedrock to Claude Platform on AWS. If production traffic depends on them, the migration should wait until the organization has verified that the arrangement is active and covers every model it calls. That arrangement is Zero Data Retention (ZDR), an opt-in that mirrors the first-party Claude API policy and is requested from the Anthropic account representative.